**Q: After the MVP, what does AI change? Launch and growth specifically.**

Anthropic's *The Founder's Playbook: Building an AI-Native Startup* describes one shift for each of those stages. At launch, readiness compresses from a pre-launch scramble into a continuous workstream, so preparation becomes ongoing work and stops being a rush just before release. At scale, the operational weight that used to force early hires into firefighting roles can increasingly be handed off to AI. According to the playbook, that handoff frees the team to spend its attention on the judgment calls that become the startup's moat, its lasting advantage over competitors. The wording is "increasingly," so the guide presents the handoff as a growing possibility and not a finished one.